**Picture plus question in one user turn, Rust SDK. The array won't type-check when I mix the two. What am I missing?**

Probably the `.into()` on the image. In the beta Anthropic Rust SDK, `MessageParam::user` takes an array of content blocks. Build the image with `ImageBlockParam::from_bytes`, convert it with `.into()`, and write the text as `ContentBlockParam::text`:

```rust
let turn = MessageParam::user([
    ImageBlockParam::from_bytes(bytes, Base64ImageSourceMediaType::Png).into(),
    ContentBlockParam::text("Which button is highlighted?"),
]);
```

The `bytes` value holds the PNG file's contents, and the second argument states the media type. Skip any base64 step of your own, because the SDK encodes the image for you before it goes to the Claude API.